**Q: I'm tidying up the error handling in our PHP app that calls Claude. I'd love to branch on the type of API error, and also get more structured information about why a message stopped. Does the SDK give me any of that?**

Yes, from version 0.9.0 of the Anthropic PHP SDK (anthropic-sdk-php), released on 2026-04-01. That version added an error type field to the `APIStatusException` class, and it added structured `stop_details` to message responses. It also brought support for API key authentication in Bedrock.

If you work with the beta types on a much newer release, one later change matters. Version 1.25.0 (2026-12-22) made `stop_details` a union in the beta types, so check its type before reading a refusal's fields.